To keep a submitted form's contents from being passed along when the browser heads to Claude's sign-in, avoid a 307 response and answer with 302 or 303. This applies to the `POST` form through which someone already logged in to your app adds Claude as a login method in the Sign in with Claude beta. That form also affects your Content Security Policy: where the policy includes `form-action`, the directive needs `https://auth.claude.com` among its entries.